RED (Escalate) is the most serious of the three deviation ratings in the `/review-contract` skill, which ships in the Legal plugin of Anthropic's knowledge-work-plugins repository. The skill applies it when a clause falls outside the acceptable range, triggers a defined escalation criterion, or poses material risk. The acceptable ranges and escalation triggers are meant to be defined in the organization's negotiation playbook. A RED clause requires senior counsel review, outside counsel involvement, or sign-off from a business decision-maker.